Cresta is a customer experience company founded in 2017. Anthropic's profile of it on claude.com, dated October 5, 2026, named Ping Wu as CEO and listed its growth as $270M+ raised and $100M+ in annual recurring revenue (ARR). The same profile named United Airlines, CVS Health, and Marriott among the organizations that Cresta was helping to deliver customer experiences. Cresta built the agent builder Conductor on the Claude Agent SDK.